Older Claude API integrations may still send beta headers to turn on tool features that no longer need them. From February 5, 2026, every model and platform offers fine-grained tool streaming without such a header. A larger group became usable header-free on February 17, 2026: the memory tool, tool use examples, the tool search tool, web fetch, web search, code execution and programmatic tool calling.